**Mixed geographies are not permitted within one roster**

Three specialist agents and a coordinator that directs them form a single group for geography purposes in Claude Managed Agents. If any of the four is pinned, all four need that same value, for example this `model` object on each:

```json
{"id": "claude-opus-5-6", "inference_geo": "us"}
```

The only other valid arrangement leaves all four unpinned. Partial pinning and differing values both break the requirement that a multiagent roster be geo-uniform in `inference_geo`.